Config settings in Claude for Government reach people on two schedules, depending on what they govern. Those that govern the admin portal apply immediately. Those that govern the Claude applications are delivered to each member's application the next time it refreshes its configuration. The administrator has nothing to push. Delivery is not always the last step, as most changes take effect when the member restarts the application.